**Q: After the Zoom plugin's sample bot books a meeting, it posts a structured message rather than a plain line of text, right?**

Correct. The sample Team Chat bot in the Zoom plugin of Anthropic's knowledge-work-plugins repository confirms with a chatbot message built from a `head` and a `body` array:

```javascript
await sendChatbotMessage(toJid, accountId, {
  head: { text: 'Meeting Created' },
  body: [
    { type: 'message', text: `Meeting "${topic}" created successfully!` },
    {
      type: 'fields',
      items: [
        { key: 'Start Time', value: start_time },
        { key: 'Duration', value: `${duration} minutes` },
        { key: 'Join URL', value: meetingData.join_url }
      ]
    },
    {
      type: 'actions',
      items: [
        { text: 'Join Meeting', value: `join_${meetingData.id}`, style: 'Primary' },
        { text: 'Share Link', value: `share_${meetingData.id}`, style: 'Default' }
      ]
    }
  ]
});
```

The `head` is `{ text: 'Meeting Created' }`. The `body` holds three elements: a `message` with the success text, a `fields` element whose key/value items show the start time, duration and `join_url`, and an `actions` element with buttons.